# Worked example: finishing a form by keyboard with computer use

Consider an agent built on the Claude API's computer use toolset (`computer_toolset_20260801`) with Claude Opus 5.5. It has to open a desktop application, fill in a field, and save. Early runs stall around a dropdown, which is a recognized weak spot: dropdowns and scrollbars can be tricky for computer use models, including Claude Opus 5.5, to manipulate with mouse movements. The suggested remedy is to prompt for keyboard shortcuts, so the developer adds "Use keyboard shortcuts to move between fields and to save."

One possible run uses these member tools, each arriving as a `tool_use` block with `"toolset_name": "computer"`:

| Step | `name` | `input` |
| --- | --- | --- |
| Let the application load | `wait` | `{"duration": 5}` |
| Move to the field | `key` | `{"text": "Tab", "repeat": 4}` |
| Enter the value | `type` | `{"text": "Quarterly report"}` |
| Save | `key` | `{"text": "ctrl+s"}` |

Both `type` and `key` have a `text` parameter, but they read it differently. With `type`, the string is entered literally at the current keyboard focus. With `key`, it names a key or a `+`-joined combination, for example `"Return"`, `"ctrl+s"`, or `"alt+Tab"`. The optional `repeat` on `key` runs from 1 to 100 and defaults to 1.

The `duration` given to `wait` is a pause in seconds before the next action. Had the application needed a sustained press, `hold_key` would fit: it keeps the key or combination in `text` down for `duration` seconds. Both `wait` and `hold_key` allow at most 300 seconds.